The Resumable Messages beta is identified by this header value:

```
resumption-2026-10-08
```

The feature, which lets an application resume a paused turn, has beta status on the Claude API, on Claude Platform on AWS and on Microsoft Foundry. It is also in beta on Claude Models on Google Cloud, in both the Anthropic managed form and the Google managed form.